**Quicker replies during an outage**

An on-call engineer named Wen is working through a failing deploy with Claude in a Slack thread. Each minute matters, and she would pay more for quicker output until the fix ships.

Claude Tag, which is Claude working in Slack, has fast mode for this. Fast mode gives faster output at a higher cost per token, and a command switches it:

```text
@Claude !fast
@Claude !fast off
```

`!fast` turns fast mode on, and `!fast on` does the same. `!fast off` returns to standard speed, which Wen sends once the incident ends.

The wording has to be exact. Any other text after `!fast` makes the message an ordinary prompt, so "@Claude !fast check the logs" is not treated as the command. Wen sends the command alone and her request separately. Fast mode runs on Opus models, and replies speed up only if the session's Opus version supports it.